At a municipal housing office, Beatriz has verified the email domain, connected single sign-on and assigned seats in Claude for Government. A caseworker trying it for the first time still can't get in.

A missing routing rule would explain it. Routing rules in Claude for Government determine which organization a person enters at sign-in. A new person whom no rule matches isn't placed anywhere and is unable to sign in at all. The tenant therefore needs at least one rule that covers its users.

Beatriz doesn't need an elaborate scheme on day one. One rule that sends everyone with the office's main email domain to its main organization is sufficient for getting started. She can add it in the Routing step of the tenant setup wizard.